While reviewing a received folder, a systems administrator spots a file named `innocent.txt` that is really a link to somewhere else on the disk. Could it drag a credentials file into the contract database? The documents server behind the contracts skill of Anthropic's Claude for Healthcare plugin is built to prevent that. Filesystem paths enter in one module, `servers/documents/src/ingest.mjs`, and only through two tools, `corpus_register` and `corpus_prepare`. Both canonicalize the root, resolving symlinks, and require a real directory. The scan beneath it never follows symlinks. Every entry is lstat-classified, and anything that isn't a regular file reached through regular directories is reported as excluded, not read. Every other tool takes names and ids, so a quote inside a document can't steer a tool at a path.